Strict tool use, the Claude API setting `strict: true` on a tool, matters for agents because a reliable agentic system requires guaranteed schema conformance, meaning tool inputs that match the tool's JSON Schema. When strict mode is off, Claude might produce an incompatible type, for instance `"2"` where `2` is expected, or leave out a required field. Either mistake breaks functions and causes runtime errors.